A maker of CAD software is adding a feature that writes drawing macros from plain-language requests, and the team must pick a Claude model. Someone proposes sorting the price list and taking the cheapest row.

Among the newest models in Anthropic's cost measurements, the order from lowest to highest cost and capability is Claude Haiku 5.5, Claude Sonnet 5.5, Claude Opus 5.5, and Claude Fable 5.2, the frontier model. That ranking frames the choice, but the comparison should use cost per completed task, not cost per token. Here that means total spend divided by macros that work.

The same test applies later. A newer model can raise or lower cost per task, so the team tests an upgrade on its own macro requests before switching. In Anthropic's internal, directional coding tests, most upgrades cost less per solved task.